Lena is preparing a Zoom app that will read co-browsing sessions, and she has to decide which permissions to request. She assumes that four closely related endpoints will share one permission, and she is about to guess its name.

The Cobrowse SDK API reference in the partner-built Zoom plugin, in Anthropic's knowledge-work-plugins repository, advises a check first. It notes that scope names, the permissions an app requests, are defined per operation and are frequently granular. Its instruction is to "Check the API Hub operation page for the exact scopes before implementation." The reference's endpoint table lists methods, paths, summaries and operation IDs, and has no scope column. So for each operation she plans to call, such as `Listlivesessions` or `Listsessionusers`, Lena opens its Zoom API Hub page and records the scopes shown there.